An IT administrator at an organization under HIPAA lists several in-house plugins to run early in Claude Code. She wants to know whether one of them could overrule the check that enforces her tool blocks.

That check comes from `hipaa-default`, a mod built into Claude Code. A mod is a plugin whose behaviour lives in a hooks module, and this one holds the calls of mods and settings hooks to what an administrator blocked or denied, unless the code is the organization's own. It sits first in the `prepend` tier. That places it ahead of `sec-default`, the built-in mod that keeps an organization's settings and policies out of reach of plugins a person installs, and ahead of whatever `prependPlugins` lists. Because of that position, no other hook answers over `hipaa-default` or goes on past it, so her listed plugins come after it.